Commercial contracting work includes checking vendor agreements, NDAs and SaaS subscriptions against a sales-side or purchasing-side playbook, catching renewal dates and cancel-by deadlines, sending escalations to the correct approver, and explaining the results to business colleagues in a readable summary. In Claude Cowork, a single plugin covers all four jobs. It is called Commercial Legal, and it belongs to a set of twelve practice-area plugins made for legal teams.